Reading the transcript of a Cowork scheduled task's cloud run is possible for a Claude Enterprise organization, but fetching the task that produced the run is not. The same holds for enumerating the tasks that users have set up and for removing one of them by API call. All three operations, listing, retrieving and deleting scheduled tasks, have no endpoint in the Compliance API.